**Q: What's actually configurable on a Claude Enterprise MCP tunnel? I assumed it was just Helm values.**

Chart values are one of two areas. Configuration of MCP tunnels in Claude Enterprise covers proxy settings as well as chart values. The proxy is the component whose image is `tunnel-gateway` in the current release, and the chart is the Helm chart used for Kubernetes deployments, where upgrade commands use `values.yaml` unless a step says otherwise. Be careful with values from an alpha install: a `3.0.0-alpha` release of the chart uses different values and image names. Contact your Anthropic account team for the steps before you create a token or upgrade from one.